# How to Customize the Autonomous Coding Agent Demo

The Autonomous Coding Agent Demo is the `autonomous-coding` quickstart in Anthropic's anthropics/claude-quickstarts repository. It is a minimal harness, built on the Claude Agent SDK, in which an initializer agent plans an application in the first session and a coding agent builds it over later sessions. Two of its settings are changed by editing files in the quickstart's directory.

**To make a demo finish sooner**

1. Open `prompts/initializer_prompt.md`, the prompt used for the first session.
2. Find the "200 features" requirement.
3. Replace it with a smaller number. The README offers 20-50 features as an example of a quicker demo.

The figure of 200 was chosen for comprehensive coverage, and building all 200 features typically requires many hours of total runtime across multiple sessions.

**To change which bash commands the agent may run**

1. Open `security.py`, which handles the bash command allowlist and its validation. An allowlist is the set of commands that are permitted; the demo's security hook blocks any command outside it.
2. Locate `ALLOWED_COMMANDS`.
3. Add the commands you want to permit, or remove the ones you want to forbid.

With the edits in place, start the demo in the usual way:

```bash
python autonomous_agent_demo.py --project-dir ./my_project
```

**License**

Under its License heading, the demo's README gives a single line: "Internal Anthropic use."